The learning-output-style plugin from Anthropic gives Claude a fixed format for educational insights. A block opens with a `★ Insight` header line, holds 2-3 key educational points about the codebase or implementation, and closes with a horizontal rule line. The template in the plugin's README looks like this:

```
`★ Insight ─────────────────────────────────────`
[2-3 key educational points about the codebase or implementation]
`─────────────────────────────────────────────────`
```